`client_assertion_type` and `client_assertion` are the fields that a confidential client drops when it authenticates with a client secret in signing in with Claude (beta). Their replacement is a single field, `client_secret`, which carries the secret in the request body. Sending the secret through HTTP Basic authentication isn't an alternative, because that scheme isn't supported.